# Code review: an Okta-only issuer setting for Enterprise Managed Auth

This change adds identity provider-issued assertions to a Claude connector's authorization server. In Enterprise Managed Auth (Claude Team and Enterprise plans), Claude trades such an assertion, a signed JWT, for an access token. The pseudocode uses the team's own helper names.

```
setting "okta_issuer_url":
    if not is_okta_domain(url): error "Invalid Okta URL"
    if has_path(url): error "Invalid Okta URL"

validate(assertion):
    keys = hardcoded_keys()
    verify_signature(assertion, keys)
    check(assertion, exp)
    return access_token
```

**1. The domain restriction should go.** These assertions work with Okta today, yet a connector that accepts them should be built for any identity provider. Administrators of each workspace register their own issuer URL, whatever its domain.

**2. The path check rejects valid input.** Issuer URLs can include a path.

**3. The wording names a vendor.** Provider names stay out of setting names and error messages, so `issuer_url` and "Invalid issuer URL" would be better. In the setup documentation, the general steps come first and each provider gets a short section afterward.

**4. The keys come from the wrong place.** Obtain signing keys through the issuer's discovery document.

**5. Validation is incomplete.** Begin by checking that `iss` is registered for the workspace, then fetch that issuer's keys and verify the signature. After that, validate `typ`, `aud`, `client_id`, `exp` and `jti`. Every issuer gets these same checks.

```
validate(assertion, workspace):
    require assertion.iss in workspace.issuers
    keys = keys_from_discovery(assertion.iss)
    verify_signature(assertion, keys)
    check(assertion, typ, aud, client_id, exp, jti)
    return access_token
```